**The Owner role and Claude Approvals**

An Owner role in the Claude organization can change or switch off Claude Approvals, the policy-driven check on GitHub pull requests. An Owner can pick another config repository or turn off the organization policy. An Owner can also turn off Approvals at three levels: for a GitHub organization, for a repository whose **Edit** dialog shows **Claude Approvals**, or for the whole Claude organization.